Two automation jobs at Samuel's insurance company sometimes update the same organization-owned Plugin in Claude Enterprise at the same moment. When that happens, one job logs a `503` and pages him. He isn't sure whether resending could apply the change twice or corrupt something.

Resending is safe. When simultaneous writes for one Plugin reach the Plugins API's Set Plugin Installation Setting endpoint (`POST /v1/organizations/plugins/{plugin_id}/installation_settings/{target}`), the server can answer some with `503` instead of applying them. That response includes this header:

```
x-should-retry: true
```

Samuel changes the error handler: on a `503` with that header, the job waits a second or two and sends the identical request again rather than raising an alert. He also reschedules the jobs so that they don't overlap, since a Plugin's installation-setting writes should be sent one at a time.